A result of {correct: yes, formatted: no, concise: yes} tells an eval's owner much more than a score of 0.6, because it shows which property failed. Yes-or-no verdicts of this kind are also easier to reproduce and to calibrate than a blended figure. For those reasons, independent properties are better graded one at a time, preferably each in an LLM call of its own. This advice appears in `audit.md`, the eval health checklist of the eval-audit-and-sweep skill that Anthropic published for its "Picking the Right Model" workshop in the cwc-workshops repository.